# Troubleshooting a browser toolset driver (Anthropic TypeScript SDK)

These entries cover drivers that subclass `BetaAbstractBrowserToolset20260801` for the beta toolset `browser_toolset_20260801`.

**Clicks land in the wrong place.** Coordinates are viewport pixels, measured in the frame of a full-viewport screenshot. A full-page capture or a different device scale factor breaks that match. Capture only the viewport at device scale factor 1, or scale the coordinates in your driver.

**The API rejects a screenshot.** The SDK never resizes images, and the API refuses one that exceeds the model's image limits. Keeping the image within those limits is the driver's job.

**A page read produces an enormous result.** Text from a reading member such as `get_page_text` is sent uncut, so cap its length yourself. A returned string is text for the model, and an action such as a click should return one line at most. Check each member's signature in the base class for its return type.

**Details returned from `list_tabs` never reach the model.** The return values of `list_tabs`, `new_tab` and `switch_tab` are not shown to it. Tab information arrives through the `browser_state` block, so put it in your state report.

**The run stops right after a refused or failed call.** Look at `browserState(ctx)`, the state report that you pass as a required constructor option (it is not an overridable method). The SDK calls it after every call, successful or not, and an exception from it ends the run. Catch failures inside it.

**The model is offered members the driver doesn't implement.** Overriding `execute`, the method that wraps every call, marks all members as served, so every member that is on by default gets offered. Disable the unserved ones through `configs`, for example `configs: { zoom: { enabled: false } }`.